**Q: I decorated my Python function with `@tool`. Do I now have to launch a separate MCP server process for it?**

No separate process is needed. The Python Claude Agent SDK wraps `@tool` functions in an in-process MCP server, one that runs inside your application. Import `create_sdk_mcp_server` from `claude_agent_sdk` and give it a name, a version and the list of decorated functions:

```python
from claude_agent_sdk import tool, create_sdk_mcp_server


@tool("convert_units", "Convert a value from one unit to another",
      {"from_unit": str, "to_unit": str, "value": float})
async def convert_units(args):
    ...


converter_server = create_sdk_mcp_server(
    name="converter",
    version="1.0.0",
    tools=[convert_units],
)
```

The decorator defines the tool, and the server is what you register with Claude, by passing it among the MCP servers for `query()`. The TypeScript counterpart of this function is `createSdkMcpServer`.